**Declaring a tool family in one entry**

One nameless entry in `tools[]` is enough to declare an entire family of browser or computer tools in the Claude beta Messages API. Such an entry is called a toolset and has no `name` field. A developer can disable individual members of the family through `configs`, and those members are then absent from the schema of the tool that the model is served. The browser family uses `BetaBrowserToolset20260801`, and the computer family uses `BetaComputerToolset20260801`.